**`async_tools` and false edit detection in older `ant` versions**

`async_tools` is a field in the Claude API deployment response that some older `ant` CLI versions read as an edit, causing `ant apply` to refuse a deployment no one changed. Updating to CLI 2.18.0 or later avoids the problem. Those versions still refuse a deployment that was paused or unpaused since its last apply, including a pause the server made after a failed run. Whenever that happens, check that nobody made other changes to your resources, then use `--force` for that single apply.